Marta runs support for a company that sells commercial espresso machines. She tried asking Claude about her firm's warranty tiers and part numbers, and the replies were generic. Her stopgap has been to copy paragraphs out of the help center by hand before every question.

The technique that fits is Retrieval Augmented Generation, usually shortened to RAG. Claude excels at a wide range of tasks, but it may struggle with queries that are specific to one company's business context. RAG lets Claude draw on a company's internal knowledge bases or customer support documents, which significantly improves its ability to answer domain-specific questions. For Marta, the help center becomes the knowledge base. Anthropic's Claude Cookbook guide "Retrieval augmented generation" (July 2, 2024) shows how to build such a system in Python, starting from an in-memory vector database and embeddings from Voyage AI.